**Q: I'm drafting tickets for our user profiles rollout on the Claude API. What comes first, and is there a verification step?**

Start with creation and attribution. Create a user profile for each end customer, meaning each customer who uses Claude through your product or platform, and send that profile's ID on every request you make for them. Verification is the next ticket: check that your end customers' requests really do carry a user profile ID. A third step applies if you offer end customers zero data retention (ZDR) in promptable offerings on certain models, and you can begin it before the first two are finished. If you use Claude through a cloud platform, begin with Anthropic's guidance on using user profiles on a cloud platform.